Omar's Git settings carry his personal name and email, but the Claude Code plugin he is starting should be credited to his team. He also has a half-finished attempt under the same plugin name that he wants to replace.

`claude plugin init` has flags for both needs. `--author <name>` sets the author name and otherwise defaults to `git config user.name`. `--author-email <email>` sets the email and otherwise defaults to `git config user.email`. `--description <text>` fills in the manifest description. `-f` or `--force` overwrites an existing `.claude-plugin/` at the target, which sits under `~/.claude/skills/<name>/`.

```bash
claude plugin init my-helper --description "Release checklist helper" \
  --author "Platform Team" --author-email platform@example.com --force
```

Without `--force`, the existing scaffold would make the command exit `1` and write nothing.